**Staging reaches sites that the demo never could**

The team behind a podcast show-notes generator built its demo setup by clicking through the Claude Console, and the agent could not contact any outside host. Their deployment script later created the staging setup through the API, and scripts there downloaded from anywhere.

Both results are the defaults for cloud environments in Claude Managed Agents (beta). An environment is the sandbox configuration a session runs in. The Console's creation form begins with **Limited** selected and nothing else allowed. An API create request that leaves out `networking` receives `unrestricted` outbound access instead. The fix is to state the mode in every API request, as in this Python call:

```python
environment = client.beta.environments.create(
    name="show-notes-staging",
    config={
        "type": "cloud",
        "networking": {"type": "limited"},
    },
)
```

With only `type` set to `limited`, no hosts are allowed until more fields are added.